# Denying Instead of Prompting in Claude Code

A permission prompt in Claude Code is the point at which a tool call waits for the user's approval. When someone is watching the session, the wait ends as soon as they respond. In an unattended session, nobody is there to respond, and the work stops at the prompt.

The setting `permissions.denyInsteadOfPrompting` changes what happens at that point. When it is set to true, a tool call that would have waited for approval is denied, and the turn continues. The call is refused rather than approved, and the session keeps working instead of pausing. Anthropic describes the result as unattended sessions that stop less often.

The setting can be combined with Claude Code's auto mode. With the two paired, any call that would still need a permission prompt is denied.

## Where the setting works

Support begins with Claude Code 2.1.319. From that version, `permissions.denyInsteadOfPrompting` applies in six kinds of session:

- terminal sessions
- `-p` runs
- the VS Code extension
- local desktop sessions
- subagents
- agent teams

A developer who leaves a `-p` run going on Claude Code 2.1.319 with the setting turned on will therefore find that a call needing approval was denied and that the turn went on past it.